Bookkeeping for a small print shop falls to Hollis, who wants help closing the month, paying suppliers, planning payroll and preparing for taxes. In Anthropic's Small Business plugin, the four commands for this work share one starting gate: a ledger, meaning any of MYOB, NetSuite, QuickBooks, Xero or Zoho Books, with none ranked above another.

- `/close-month` needs the ledger alone.
- `/pay-the-bills` also needs Mail, which is Gmail or Microsoft 365.
- `/plan-payroll` uses Gusto or QuickBooks Payroll for the timesheet leg.
- `/tax-prep` starts with the ledger, but its tax math runs only for a US business.

Hollis should connect the ledger first. The plugin does not provide financial, tax, legal or HR advice, so its outputs need review by the owner and, where appropriate, a qualified professional.